**Q: We have a lot of plans, addons and prices in Chargebee. Which tools in the Chargebee plugin for Claude deal with those?**

Eight tools do, all under the `products_lookup-` prefix, which makes this the largest lookup group in the plugin's Claude marketplace listing. Two are named for searching, four for retrieving and two for listing:

- `products_lookup-search_plans_tool`
- `products_lookup-search_addons_tool`
- `products_lookup-retrieve_plan_tool`
- `products_lookup-retrieve_addon_tool`
- `products_lookup-retrieve_item_tool`
- `products_lookup-retrieve_item_price_tool`
- `products_lookup-list_item_prices_tool`
- `products_lookup-list_items_tool`

Plans and addons each have a search tool and a retrieve tool. Items and item prices each have a retrieve tool and a list tool.